# Questions and answers: credential files in the Claude Desktop on 3P data directory

**Why does Claude Desktop on third-party (3P) write credentials to files at all?**
Some processes have no in-memory channel for receiving credentials, so they read them from short-lived files that the app writes. The app gives all of these files owner-only permissions and removes them automatically.

**What is in `ccd-session-secrets/`?**
Each `<session-id>/` subdirectory holds a session's short-lived AWS credentials files. This applies to sessions on Amazon Bedrock or Claude Platform on AWS that use in-app AWS sign-in. Sessions on Google Cloud's Agent Platform write nothing there.

**Who can open that directory?**
It is created owner-only, with mode `0700` on macOS and per-user ACLs on Windows.

**How long do those files last?**
A session's directory exists from the session's start to its end. Three events also sweep the whole directory: each launch, each quit, and the user's sign-out from the inference provider.

**What is `cli-probe/` for?**
The **Test connection** action in the in-app configuration window uses it for the same kind of AWS credentials files. They are removed at the end of the test and at each quit.

**Can an API key that a user saved in the configuration window be on disk unencrypted?**
Yes. Saved keys are stored in the `configLibrary/` files, and Claude Desktop 4.4212.0 or later encrypts them where the app can use the operating system's secure storage. A device with no usable secure storage, such as Linux without GNOME Keyring or KWallet, keeps the key unencrypted. The configuration window then shows this text under the key: **This key is saved unencrypted on this computer.**